**What context editing tells each model before it clears results**

Context editing can remove old tool results from a conversation on the Claude API, and it is in beta. Whether the model hears about the removal beforehand varies. Claude Sonnet 5.5 receives a warning first, and Claude Sonnet 5.6 receives none. The difference can affect an application without any API error, so developers should confirm that their agent saves the results it needs before they are cleared.